Create Tunnel Certificate, part of the Claude API's Tunnels API (research preview), can be called with curl as shown below. `$TUNNEL_ID` holds the tunnel's ID. The value of `ca_certificate_pem` is a placeholder: replace it with the PEM text of exactly one public CA certificate, with no private key.

```bash
curl https://api.anthropic.com/v1/tunnels/$TUNNEL_ID/certificates \
    -H 'Content-Type: application/json' \
    -H 'anthropic-version: 2026-10-21' \
    -H 'anthropic-beta: mcp-tunnels-2026-06-22' \
    -H "Authorization: Bearer $ANTHROPIC_API_KEY" \
    -d '{
          "ca_certificate_pem": "ca_certificate_pem"
        }'
```